**Q: I've written hundreds of founder emails over the years and I have my own way of doing it. Can the deal-sourcing skill make its drafts sound like me?**

It has an instruction for that, called voice matching. If you have sent outreach emails before, the deal-sourcing skill in Anthropic's anthropics/financial-services repository tells Claude to study them and match your tone and style. To find examples, Claude is directed to search Gmail for "sent" emails containing keywords like "reaching out", "introduction" and "partnership". The instruction is conditional on prior outreach emails existing. It belongs to the skill's third step, Draft Founder Outreach, where the personalized cold emails to founders and CEOs are written.